Twelve consultants at a small firm share a Claude Team plan, and each keeps a private note of brand colors to paste into chats. Their designer, Marek, dreads sitting with each person to get the look right.

He doesn't need to. On Claude Team and Enterprise plans, a design system (the stored colors, typography, components, and layout patterns that Claude applies to new designs and decks) is set up once by the designer or brand owner, and everyone's work picks it up from then on.

Marek should check two conditions before starting. First, Design systems has to be on for the organization. It's on by default on Team plans, while on Enterprise an owner turns it on in Organization settings > Artifacts. Second, an owner may limit who can publish a design system or set the default. The feature is in beta.